**Claude Code was counting down to my limit reset, I ran `/tui`, and the task never continued. Bug?**

That's expected. Claude Code's wait for a claude.ai usage limit reset ends, without continuing the task, whenever the conversation changes hands. Relaunching with `/tui` counts, and so does relaunching with `/restart`. These actions end the wait too:

- switching accounts with `/login`
- clearing or rewinding the conversation
- opening another session with `/resume`
- pulling a session in with `/teleport`
- moving the session to Claude Desktop, to a background session, or to the cloud

If you want the automatic continuation to happen at the reset, avoid these actions until the wait is over.